A backend developer named Sofia heard that her company gathers data about coding sessions, and she wants to see where it goes and what it contains. Her administrator wants the same answer for another reason: he typed a collector address into a form and hasn't confirmed that terminals use it.

The form is the **OTLP endpoint** field in the Enterprise Admin Console, which gives Claude Code an OpenTelemetry collector to send telemetry to while developers are signed in to the organization. Both of them can check it in one place. Sofia starts `claude`, runs `/status`, and reads the **Telemetry** row. If the administrator filled in **OTLP endpoint**, the row shows the collector's host, marked `(set by your organization)`, along with the content that Claude Code sends.